**My router sometimes hands a conversation to a different Claude model. Will thinking blocks that the new model can't read cost me anything or cause trouble?**

They cost nothing, so include them. When a request to the Claude API contains thinking blocks written by another model, the API drops whichever ones the current model can't read and doesn't charge for them. Your code has no filtering to do.

Removing them yourself has a downside: it also loses a fallback credit. Which models can read each other's blocks varies, and the API applies that for you. Pass the earlier assistant messages through the router unchanged, thinking blocks included.